A chemistry-lab notebook product has tuned how hard its analysis assistant works on each task. A developer swaps in `claude-opus-5-6` for one run by name alone and assumes the tuning came along.

It did not. In Managed Agents on Claude Platform, a `model` override inside `agent_with_overrides` (the per-session form of the `agent` parameter) replaces the agent's `model` object in full. The agent's own `effort` is not carried over, and an override without `effort` runs at that model's default effort level. To run at a specific level, set `effort` inside the override's `model` object. In Python, with `wanted_effort` holding the chosen level:

```python
session = client.beta.sessions.create(
    agent={
        "type": "agent_with_overrides",
        "id": agent.id,
        "model": {"id": "claude-opus-5-6", "effort": wanted_effort},
    },
    environment_id=environment_id,
)
```

A level that the model doesn't support returns a 400 error.